Every row in a veterinary clinic's usage spreadsheet has two blank columns, "reason for ending" and "tokens out". The discharge-note tool that fills the sheet reads Claude's stream over raw HTTP and looks for both values at the top level of the JSON.

It has the nesting wrong. In a Claude API stream, both values come in the `message_delta` event, which carries message-level updates. Over raw HTTP the stream arrives as Server-Sent Events (SSE), and this event looks like:

```
event: message_delta
data: {"type":"message_delta","delta":{"stop_reason":"end_turn"},"usage":{"output_tokens":12}}
```

`stop_reason`, which says why generation stopped, sits inside `delta`. `output_tokens` sits inside `usage`, a sibling of `delta` and not a child of it. After parsing the `data:` line, the tool should read `delta.stop_reason` (here `end_turn`) and `usage.output_tokens` (here `12`) to fill its two columns.